**`prefix_mismatch_behavior` in the Message Batches API**

`thinking.block_binding.prefix_mismatch_behavior` (beta `thinking-binding-controls-2026-08-01`) has its own default in Claude's Message Batches API. It concerns thinking blocks that fail the history-editing check, which happens when the system prompt, tools or an earlier message changed after the block was produced, on models such as Claude Opus 5.6. Left unset, the batch drops the failing blocks or, on some models, can let them through, and the item doesn't fail. An item ends as `errored` on this check only with this setting:

```json
{"thinking": {"block_binding": {"prefix_mismatch_behavior": "error"}}}
```